Mei started a review of what attackers can reach in her firmware update server, expecting to be done over coffee. It's still running, and a teammate wants her to switch branches for a quick hotfix in the same checkout.

The hotfix has to wait. Mei ran `/claude-security:attack-surface-analysis` from the Claude Security plugin for Claude Code, which examines the parts of a project that an attacker can reach and proposes changes to shrink them. An analysis may take a long time and use a significant number of tokens, so a lengthy run isn't surprising.

Until it ends, Mei should:

* Leave Claude Code open.
* Make no commits.
* Stay on the same branch.
* Leave the files unedited.

Next time she can start the analysis when she won't need the checkout for a while. The finished report is `CLAUDE-SECURITY-<timestamp>/CLAUDE-SECURITY-RESULTS.md`, in the folder where she started Claude Code.